**`"disabled"` workflows for a cost-sensitive agent**

`workflows: {"type": "disabled"}` is the line that a low-cost Claude Managed Agents (beta) agent needs in its `multiagent_20261001` block. It stops the agent from starting workflow runs, the background jobs in which many agents work in phases and every one of them uses tokens. It has to be written out, as workflows are on by default for this type.

```python
multiagent={
    "type": "multiagent_20261001",
    "subagents": {"type": "enabled", "predefined_agents": [reviewer.id],
                  "inline_agents": {"type": "disabled"}},
    "workflows": {"type": "disabled"},
}
```

The example uses the Python SDK, and the type is unavailable on Amazon Bedrock.